An instructional coach supports two math teachers. One uses the Illustrative Mathematics (IM) curriculum and the other does not. Both draft plans with Claude for Teachers, and the coach wants to know whether she will be reading two different formats.

She will read one. The math reference file of the `k12-lesson-plan-creation` skill, in Anthropic's k12-teacher-skills repository, branches on curriculum: a teacher is treated as IM-confirmed when the conversation shows signs of IM use, and as not IM-confirmed otherwise. The branch changes things such as terminology, but the file prescribes the same five sections for both paths, in this order:

1. At a glance
2. Learning goal
3. Vocabulary & anticipated challenges
4. Lesson sequence
5. If you adapt this lesson

The phases inside Lesson sequence follow the teacher's curriculum branch.